An owner using Anthropic's small-business plugin can choose once how deliverables arrive: as house-style pages (`visual artifacts`, used by default or when nothing is stored), as `docx`, `md`, `notion` or `canva` output, or by `best for skill`. Asking for a particular format in the moment, like a Word doc, takes priority during that run without changing the saved choice. The choice is recorded during `smb-onboard` as the `Output preference` line of the `## Business context` block.